**We typo'd a workspace name on Claude Platform on AWS. Do we need a support ticket to fix it?**

You can rename it yourself, in any of three places:

1. The **Workspaces** page in the AWS Console.
2. The workspace endpoints of the Admin API, if you'd rather do it programmatically.
3. The **Workspaces** page in the Claude Console, provided you signed in with the Admin role.

All three routes also let you create additional workspaces and archive existing ones. In the Claude Console, the Admin requirement covers creating and archiving as well as renaming, so choose **Admin** rather than **Developer** at sign-in if that's the route you take.